An IT administrator at a college wants Claude to work on incoming helpdesk requests. His trial script checks the ticket system every minute, all night, and mostly finds nothing new. He wonders whether the ticket system could notify him instead.

A reference answer in the evaluation set of the Claude Cookbook's Retrieval Augmented Generation guide (published July 2, 2024) described two ways to integrate Claude with a support ticket system. His script is the pull-based approach: it is easier to implement, but it makes unnecessary calls to the ticket system. The alternative is the push-based approach, which uses webhooks. Push is more scalable, but it requires a public endpoint, and that exposure has security implications.

If ticket volume is growing and he can run a public endpoint, webhooks fit. If a quick build matters more and the wasted calls are tolerable, pulling is the simpler choice.